After a round of promotions, a marketing agency has 30 people doing hands-on work and 10 people managing them. Lena, its finance lead, feels there are a lot of bosses and wants a number to test that feeling.

The number is the IC-to-manager ratio, which compares individual contributors (ICs) with managers. The org-planning skill in the human-resources plugin, from Anthropic's knowledge-work-plugins repository, lists it among its healthy org benchmarks. The skill gives 6:1 to 10:1 as the healthy range and treats a ratio below 4:1 as a sign that the organization is top-heavy.

Lena divides 30 by 10 and gets 3:1. That is below 4:1, so by the skill's benchmark the agency is top-heavy. With 30 ICs, three to five managers would put the ratio between 10:1 and 6:1, inside the healthy range.